A user profile for the whole application needs Anthropic's approval, and the Claude Console can request it. Companies that need this approval create their Enterprise Frontier Safeguards (EFS) workspace on Claude Platform in the Console, not with the Admin API. Should the page ask about end users, the test for promptable and non-promptable offerings gives the answer. After **No**, the company either picks such a profile or has setup create one, which sends Anthropic the answer.